# Multi-turn conversations in Claude Code's non-interactive mode

Adding `-p` (or `--print`) to a `claude` command runs Claude Code non-interactively, which suits scripts and CI/CD. A script is not limited to a single prompt, because two flags attach a new prompt to an earlier conversation. The `--continue` flag picks up the most recent conversation. The `--resume` flag, given a session ID, picks up one specific conversation.

The simplest multi-turn script uses `--continue`. Its first call carries no continuation flag, and every follow-up call does:

```bash
# First request
claude -p "Review this codebase for performance issues"

# Continue the most recent conversation
claude -p "Now focus on the database queries" --continue
claude -p "Generate a summary of all issues found" --continue
```

The second command narrows the review that the first one began, and the third asks for a summary of what was found. No identifier appears anywhere, since "most recent" is all that `--continue` goes by.

Background sessions add one condition. On Claude Code v2.1.257 or later, `--continue` opens a background session once that session has finished. A background session that is still running is not opened by the flag.

A conversation that grows over many follow-ups also raises the question of when the session compacts. That timing is governed by a size called the auto-compact window. When you have not set one, `claude -p` sessions use `auto`, and so do Agent SDK sessions. The `auto` value is not one number shared by all models: Anthropic tunes the size for each model.